Three coded 403 errors come from the IP allowlist endpoints of the Claude Admin API (beta). `ip_not_in_allowed_range` means the allowlist is on and your address isn't listed; send from a listed address, or try later if you just added the range. `sandbox_egress_restricted` means the request came from a Claude sandbox with restricted network access; send it from outside the sandbox. `ip_allowlist_changes_disabled` means Anthropic sets this organization's list, so reading works but replacing doesn't; contact Anthropic support.